`workspace_member_limit_exceeded` is one of the error codes specific to Create Workspace Member, the beta Claude API endpoint that adds a user to a Workspace through `POST /v1/organizations/workspaces/{workspace_id}/members`. It is returned with HTTP status 400. A client finds the string `workspace_member_limit_exceeded` as the value of `error.details.error_code` in the body of the failed response.